**I opened the "Claude for small business" collection on Claude Academy and I'm not sure what to click first. Where do I begin?**

Go to the three resources under "Start here":

1. "AI Fluency for small businesses" builds practical skills for collaborating with AI.
2. "How to install and use the Claude for Small Business plugin" gets the plugin installed, customized for your business, and through a first task.
3. "Using Claude for your small business" walks through three of that plugin's workflows and what Claude does at each step.

The first resource is about skills, while the other two center on the Claude for Small Business plugin.